**Q: Can a Claude Code rule cover both `.ts` and `.tsx` without separate lines, and is there a cap?**

Yes to both. A rule's `paths` list accepts multiple patterns and brace expansion:

```markdown
---
paths:
  - "src/**/*.{ts,tsx}"
  - "lib/**/*.ts"
---
```

Every brace group multiplies the count of expanded patterns: `src/*.{ts,tsx}` becomes two, and `{a,b}/{c,d}/*.{ts,tsx}` becomes eight. The rule's entire `paths` list shares a single budget of 1,000 expanded patterns and 4 MiB. Patterns with no braces, like `lib/**/*.ts`, aren't counted against it.

When a pattern would go over the budget, Claude Code uses it unexpanded, and its literal braces then match no files.